**Code review: removing `bash` from a Claude Managed Agents toolset entry**

*Context:* a pull request edits the JSON sent over raw HTTP to create an agent in the Claude Managed Agents beta (`managed-agents-2026-04-01`). The goal is an agent without `bash` that retains other built-in tools. The author submitted this `tools` entry:

```json
{
  "type": "agent_toolset_20260401",
  "default_config": { "enabled": false }
}
```

**Comment 1: the type is right.** `agent_toolset_20260401` is how an agent receives the built-in toolset, and `bash` is one of its configurable tools, as are `web_fetch` and `web_search`.

**Comment 2: the flag is at the wrong level.** `default_config` carries the defaults for the toolset's tools as a group. A setting aimed at one tool belongs in `configs`, where each object identifies its target by `name`. To drop only `bash`, write `{ "name": "bash", "enabled": false }` there.

**Comment 3: flip the default.** A restricted agent can be built by subtraction: set `"enabled": true` as the default, then list just the tools being removed. This agent's job has no use for the web, so the two web tools should join the list.

**Comment 4: state the permission policy.** `default_config` accepts `permission_policy` right beside `enabled`, so both fit in the same object.

Suggested replacement:

```json
{
  "type": "agent_toolset_20260401",
  "default_config": { "enabled": true, "permission_policy": { "type": "auto" } },
  "configs": [
    { "name": "bash", "enabled": false },
    { "name": "web_fetch", "enabled": false },
    { "name": "web_search", "enabled": false }
  ]
}
```

A future reader can now find the three exclusions by scanning `configs`.